A minor release of the Anthropic SDK for Rust may raise or otherwise change the minimum Rust version, and it may also alter defaults, retry rules and beta items. Such changes are noted in the changelog. Adding a field, a variant or a method is treated as non-breaking. The versioning scheme behind this, according to the repository's CLAUDE.md, is SemVer as Cargo defines it, applied to the crate that programs import as `anthropic`.